**Q: What stops the sample TypeScript MCP chatbot from calling tools forever? Also curious what system prompt it gives Claude.**

Both are constants near the top of `index.ts` in the TypeScript "Build an MCP client" tutorial for the Model Context Protocol (TypeScript MCP SDK 2.0.0 or higher):

```typescript
const MAX_TOOL_TURNS = 10;
const SYSTEM_PROMPT =
  "You are a helpful assistant. Use the available tools when they help answer the question.";
```

`MAX_TOOL_TURNS` is the cap on rounds of tool calls, and it applies per query. With the value at 10, a single query gets at most ten rounds. It is a constant defined in the client's own code.

The system prompt is two sentences long. It casts the model, `claude-haiku-5-5` in this tutorial, as a helpful assistant and tells it to use the available tools when they help answer the question.